A developer who wants to place the Zoom Meeting SDK or Video SDK inside an iframe has to handle the iframe's setup, the CORS headers and the cross-origin requirements. The partner-built Zoom plugin for Claude, found in the anthropics/knowledge-work-plugins GitHub repository, addresses this task and names zoom-meeting-sdk (Web) and zoom-video-sdk (Web) as the skills it needs. The use-case guide that covers it is titled "Web SDK Embedding".